**Q: Ubuntu packages for building a GTK app on the Zoom Video SDK?**

The "SDK Wrappers and GUI Integration" guide, part of Zoom's partner-built plugin in Anthropic's knowledge-work-plugins repository, lists six packages for Ubuntu/Debian. All are installed with `sudo apt install`:

```bash
# Ubuntu/Debian
sudo apt install build-essential cmake
sudo apt install libgtkmm-3.0-dev libsdl2-dev
sudo apt install libasound2-dev libcurl4-openssl-dev
```

The first line brings in `build-essential` and `cmake` for the build. The second adds `libgtkmm-3.0-dev` for GTKmm, the C++ wrapper for GTK, and `libsdl2-dev` for SDL2, which the guide's GTK app uses to render video. The third adds `libasound2-dev` and `libcurl4-openssl-dev`. These commands are given for Ubuntu/Debian specifically.